An IT director at an insurer has inherited years of old data jobs and dreads paying engineers to rebuild each one by hand on a new platform. She asks whether an AI assistant does anything beyond creating new pipelines on request. Anthropic's case study on Matillion, a data integration company, lists three further things Matillion does with Claude. It translates legacy codebases automatically, migrating existing ETL processes without manual recreation. It performs autonomous data operations, covering everything from sampling data to optimizing transformations at machine speed. It also maintains and optimizes existing pipelines, continuously improving performance and adapting to changing requirements. The first capability addresses her migration, and the third covers upkeep once the jobs have moved.